`availableModels`, the allowlist setting in Claude Code, applies together with Claude Enterprise organization model restrictions: a model is selectable only if `availableModels` permits it and the organization hasn't restricted it. The organization restrictions reach only sessions on the Anthropic API and LLM gateway deployments. For sessions that use a gateway credential, company sign-in, or any other provider, `availableModels` is the control that admins use instead.